Searching a company knowledge base, creating and managing issues, managing sprints, opening documentation, producing status reports and automating common workflows can all be requested in natural language from Claude Code. The plugin that provides these abilities for Atlassian Cloud products, including Jira, Confluence and Compass, appears in the Claude marketplace as Atlassian MCP.